The guide for Claude Models on Google Cloud (Anthropic managed) is at `https://platform.claude.com/docs/en/build-with-claude/claude-models-on-google-cloud/anthropic-managed.md`. It presents the `AnthropicGoogleCloud` client for each SDK language and describes the credentials and settings that the client works with. Because some features are unsupported on this offering, the guide also names them, which lets a developer compare that list with what the application uses.